**Q: The Capitec engineer who rebuilt internet banking with Claude Code must have known the system inside out already, right?**

No. He had never seen the codebase, according to Anthropic's case study on Capitec, and he spent his first week questioning whether the mission was possible. He then attached the repository to Claude Code and started working through it. Within four months he had chosen a framework, planned how to take the system apart, and decided to retire the old internet banking APIs in favor of the Capitec app's more modern backend. The build reached staff pilot in that time. Group CIO Andrew Baker said, "What he showed me after a month, I was truly shocked."